A small coding agent in Claude Managed Agents can be described with three pieces of information: what it is called, which model runs it, and which tools it has. Here the model is `claude-opus-5-6`, and the single tool entry is the agent toolset with `web_fetch` and `web_search` switched off and the `auto` permission policy as default. In TypeScript, the definition goes to `client.beta.agents.create`.

```typescript
const agent = await client.beta.agents.create({
  model: "claude-opus-5-6",
  name: "Coding Assistant",
  tools: [{
    type: "agent_toolset_20260401",
    configs: [
      { name: "web_search", enabled: false },
      { name: "web_fetch", enabled: false },
    ],
    default_config: { enabled: true, permission_policy: { type: "auto" } },
  }],
});
```